A brief that supplies 1 photo for a template that demands 3 can yield a carousel with slide 1 populated and slides 2-3 showing identical generic landscapes. Canva fills the empty slots silently with its stock graphic of clouds and green hills, and the result seems complete until the owner opens it. The social-content-engine skill in Anthropic's small-business plugin records this in its gotchas file for multi-image social templates (Instagram carousels, product grids), which can have 3+ slots. Email rows are unaffected, since the skill never sends them to Canva.